**Keeping claude.ai connectors next to centrally managed servers**

An enterprise administrator distributes an approved set of MCP (Model Context Protocol) servers to every developer's Claude Code through `managed-mcp.json`. Several teams also rely on connectors set up in claude.ai and asked to use them in Claude Code. He wants to permit that and still keep his managed file.

Claude Code 2.1.149 (May 22, 2026) added an enterprise managed setting for this, `allowAllClaudeAiMcps`. It loads claude.ai cloud MCP connectors alongside `managed-mcp.json`. The administrator enables `allowAllClaudeAiMcps` in the organization's managed settings and leaves `managed-mcp.json` in place, so developers get the claude.ai cloud connectors together with the managed servers. The release listed the setting as an Enterprise addition.